Priya runs IT for an architecture firm whose staff use Claude Desktop through the company's LLM gateway. Today she hands everyone the same API key, and she would rather have people log in as themselves, with the accounts they already use for work.

Single sign-on for an LLM gateway in Claude Desktop fits this. Each user signs in with their own work account through Microsoft Entra ID, Okta, or another OpenID Connect (OIDC) provider, so Priya distributes no shared API key. A user signs in through the browser, and Claude Desktop then sends a per-user token to the gateway on every request. The gateway checks that token to confirm who the user is.

The provider must be one that doesn't require a client secret, which rules out Google Workspace for this sign-in.